An application may have a long catalog of functions, and it can be tempting to hand all of them to Claude as tools in a single Claude API request. That choice has a downside: the model can become confused when it is given too many tools. A better plan is to select the functions that serve the task at hand and omit the rest. Keeping the set small and focused in this way is the practice of limiting tool count.